Knitters ask a craft app to turn terse pattern abbreviations into plain steps, and Claude writes the explanation. To compare two prompts, the developer shows a judge model both explanations, always with the new one first, and accepts only "A" or "B". Reading the results, she finds winners declared where the texts were nearly identical, and where both got the stitch count wrong.

Two defaults for pairwise blind comparison, where a judge picks between two candidate outputs, fix the setup. First, the judge should not be forced to name a winner: it can answer `tie` when the candidates are equal and `both_bad` when neither is acceptable. Second, the script should randomize which candidate is A and which is B on every case, instead of keeping the new prompt in a fixed position.